The setup script for a language-flashcard company marks "own key configured" as done the moment its AWS KMS key is registered. The author also went looking for a "test this key" call and found nothing.

With customer-managed encryption keys (CMEK) on Claude Platform on AWS, there is no separate validation step. The key is validated implicitly when it is attached to a workspace, because the attach call performs an encrypt/decrypt round. A key policy problem therefore surfaces at attach time, not at registration, and a successful registration doesn't show that the policy is right.

The key policy must grant access to this service principal:

```text
aws-external-anthropic.amazonaws.com
```

The script should treat the attach call as the check and handle failure there. The key must also be single-region and in the workspace's AWS account and region.